A developer working late wants to see how messages flow into a Claude Code session and how answers come back out, but she doesn't want to hook up an outside chat service just to run that check. The fakechat plugin covers this case. It is a Claude Code plugin in the `claude-plugins-official` marketplace, and it gives her a simple browser interface for testing the channel contract, the exchange of messages in and replies out, without any external service.

The loop is short. She opens a browser page and types a message. The message goes to her Claude Code session, and the assistant's reply comes back in-thread on the same page. To get there, she runs `/plugin install fakechat@claude-plugins-official` in a session and then relaunches with `claude --channels plugin:fakechat@claude-plugins-official`.